Two calls to `GET /v1/compliance/apps/sessions/remote` can disagree about whether agent-owned sessions exist. The organization-wide call, which has no prerequisite, includes them. A call scoped to particular people omits every one, agent-owned Claude Tag sessions among them, because it matches on the session's owning user alone. Scoping to people in this Claude Enterprise Compliance API endpoint requires IDs from List organization users, supplied in the `user_ids[]` parameter.